**An empty page of user profiles that is not the end**

A short or empty `data` array from the Claude API's List User Profiles endpoint (`GET /v1/user_profiles`) does not always mean that every match has been returned. This happens when the request filters with `enforcement_status[]`, since each request examines only a bounded number of profiles. Code that stops after receiving fewer than `limit` profiles can miss matches. Keep passing the cursor until `next_page` comes back null.

```json
{
  "data": [],
  "next_page": "page_MjAyNS0wNS0xNFQwMDowMDowMFo="
}
```